**The npm-based example workflows for MCP Registry publishing**

The example GitHub Actions workflows for publishing to the MCP Registry (in preview) target a local Model Context Protocol server distributed through npm. They therefore include npm steps such as `npm ci` and `npm publish`. The registry portion is not specific to npm: the steps that download and verify `mcp-publisher`, log in, and run `./mcp-publisher publish` are the same for all package types.